On Monday a test asking for this month's signups passed, and on Tuesday it failed. The QA engineer who wrote it finds that the analytics agent was right both days; more people had simply signed up.

Anthropic's data team warns that an eval written against live data goes stale the moment the underlying number moves. Its advice is to anchor ground truth, the expected answer, so it can't drift. It names three options: pin every eval to a snapshot date, write it against a stable fact table, or have the grader judge the agent's query rather than its number. The team also recommends wiring the suite into CI, so that a PR touching a dependency re-runs the affected evals. For the signups test, fixing the question to a snapshot date would stop the false failure.